Parameters with union types are those that use `anyOf` or a type array, as in:

```json
{ "type": ["string", "null"] }
```

For structured outputs on Claude 5.5 and earlier models, including Claude Mythos Preview, one request can contain at most 16 of them. The total is taken across all strict schemas in the request together. Union types are especially expensive because they create exponential compilation cost.